# Checklist: pointing an existing OpenAI Python script at Claude Opus 5.6

Use this list to run a script written with the official OpenAI Python SDK against the Claude API through Anthropic's OpenAI SDK compatibility layer.

1. **Swap the base URL.** Set it to `https://api.anthropic.com/v1/`.
2. **Swap the key.** The OpenAI key gives way to a Developer API key from the Claude Console.
3. **Check the key's scope.** A personal or service account key scoped to the organization needs the `anthropic-workspace-id` header on every request. Setting it as a default header on the client covers all calls at once.
4. **Swap the model name.** Use a Claude model, such as `claude-opus-5-6`.
5. **Confirm the endpoint.** Calls must go to Chat Completions (`POST /v1/chat/completions`). The Responses API (`POST /v1/responses`) is not supported.
6. **Delete sampling settings.** Claude 4.7 and later models, and Claude Mythos Preview, answer with a 400 error when `temperature` is below 1 or `top_p` is anything but `0.99`. Leave both fields out.

After those edits, a minimal script looks like this:

```python
import os

from openai import OpenAI

client = OpenAI(
    api_key=os.environ.get("ANTHROPIC_API_KEY"),
    base_url="https://api.anthropic.com/v1/",
)

response = client.chat.completions.create(
    model="claude-opus-5-6",
    messages=[
        {"role": "system", "content": "You are a helpful assistant."},
        {"role": "user", "content": "Who are you?"},
    ],
)

print(response.choices[0].message.content)
```

The script reads the key from the `ANTHROPIC_API_KEY` environment variable and prints Claude's reply, which is found at `response.choices[0].message.content`. It sets no workspace header, so add one if step 3 applies to the key in use.